**What uniquely identifies a spend limit? Is the user ID enough as a key?**

*I'm mirroring Claude Enterprise limits into a local cache.*

Key on two fields. The Spend Limits API identifies each spend limit by the pair of its `scope` and its `period`. The `scope` says what the limit is attached to, for example `{"type": "user", "user_id": "user_01AbCdEfGh"}`. The `period` is the recurring window over which the limit is enforced and after which spend resets.

Only `monthly` is supported, but `period` should be treated as an open set, so keep it in the key. The pair also governs writes: `POST /v1/organizations/spend_limits` is an upsert on `(scope, period)` that overwrites a user's existing limit for that period in place.